**When a link works for its author but not for a teammate**

A link to start a remote Claude Code session in Claude Desktop may work for you and fail for a colleague if you named the host by a short name from your `~/.ssh/config`. The alias depends on an entry in that file, so anyone without the entry can't use the link. This limit applies to the `ssh_host` value in a `claude://code/new` SSH link (Claude Desktop v2.110.0 or later). Writing the host itself, such as `build.example.com`, avoids relying on the alias.